When several seat tiers in a Claude for government organization have a seat limit, they take new members in a numbered sequence, and a tier with a smaller number comes ahead of a tier with a larger one. (Each seat tier bundles model access with spend limits.) The number that positions a tier in this sequence is its **Sort order** setting.